**Q: Can someone give me a curl command to see a federation rule's workspaces? I've got my API key exported already.**

Here is the call to the Claude API's List Federation Rule Workspaces endpoint:

```bash
curl https://api.anthropic.com/v1/organizations/federation_rules/$FEDERATION_RULE_ID/workspaces \
    -H 'anthropic-version: 2026-10-21' \
    -H "Authorization: Bearer $ANTHROPIC_API_KEY"
```

Check what your variable holds before running it. Despite the name `ANTHROPIC_API_KEY`, the bearer credential must be an OAuth access token with the `org:admin` scope, and Admin API keys are not accepted. Get the token from `ant auth login --scope org:admin` or a workload identity federation rule, and set `FEDERATION_RULE_ID` to the ID of the rule you want to inspect.